**Briefing: getting oriented in the Zoom plugin's `video-sdk/web` skill**

*What it is.* The Zoom plugin is a partner-built Claude plugin for planning, building and debugging Zoom integrations, published in the `anthropics/knowledge-work-plugins` repository on GitHub. One of its skills, `video-sdk/web`, gives guidance on the Zoom Video SDK for Web, which lets developers build custom browser video applications. The skill is meant for custom video sessions rather than embedded Zoom meetings.

*Which SDK release it describes.* The skill states that its documentation is "Based on **Zoom Video SDK for Web v2.3.x**".

*What to read first.* The skill singles out one document above the rest: the SDK Architecture Pattern, found at `concepts/sdk-architecture-pattern.md`. Its closing reminder calls that document "your key to unlocking the entire SDK" and says "Read it first!" The same file is where the skill sends anyone asking how to implement a particular feature. The skill's index summarizes the pattern in five steps:

1. Create client
2. Initialize SDK
3. Join session
4. Get stream
5. Use features and listen to events

The order matters in practice, because the skill warns that `getMediaStream()` only works after `join()`; the stream object is not available until the session is joined.

*What to use for operations.* Alongside the concept and example documents, the skill includes `RUNBOOK.md`. It is described as a preflight and debugging checklist that takes 5 minutes, and it appears under the skill's Operations heading.